Dmitri is a freelancer who has always run Claude Code with an API key exported in his shell profile. Now he wants the deep cloud-based bug hunt for a client's branch, and his usual setup doesn't qualify.

The feature he wants is ultrareview (`/code-review ultra`), a research preview in Claude Code. It runs as a cloud session on Anthropic's infrastructure, and for that reason it requires authentication with a claude.ai account. Switching over from an API key takes three steps, in this order:

1. Unset `ANTHROPIC_API_KEY`, along with any other credential that takes priority over a `/login` sign-in.
2. Restart Claude Code.
3. Run `/login` and sign in with the claude.ai account.

The first step matters because the key takes priority over a `/login` sign-in. With the claude.ai sign-in active, Dmitri meets the authentication requirement for `/code-review ultra`.